**Write-only header values in Inference hooks**

Custom request headers in Claude Enterprise Inference hooks are static headers, 16 at most, sent with every verdict request so the AI security server can authenticate the caller. Their values are write-only: stored encrypted, never shown again, with only the names visible after saving. Three situations call for typing the values again: saving any change to the headers (all values, not just the edited one), running **Test connection**, and changing the endpoint URL. A URL change clears the stored values so credentials never reach a new destination.